**Troubleshooting reference: bugs fixed in the browser-use-demo's browser tool**

The browser-use-demo quickstart in anthropics/claude-quickstarts gives Claude a Playwright-based browser tool, implemented in `browser_use_demo/tools/browser.py`. Its changelog records five bug fixes to that file on two dates.

| Problem | Cause | Fix | Date |
|---|---|---|---|
| JavaScript utility files not located correctly | Wrong path to the `browser_tool_utils` directory | `Path(__file__).parent / "browser_tool_utils"` became `Path(__file__).parent.parent / "browser_tool_utils"` | 10/6/25 |
| `KEY_MAP` not imported correctly | Wrong relative import path | `.browser_tool_utils.browser_key_map` became `..browser_tool_utils.browser_key_map` | 10/6/25 |
| AttributeError in the cleanup method | `cdp_url` was never initialized | The attribute is now initialized in `__init__` | 10/6/25 |
| `find` always used plain text search | `temperature` was passed to `messages.create()` | The argument was removed | 9/29/26 |
| `find` model call returned 404 | The model was retired | The model was replaced | 9/29/26 |

The two `find` bugs need more explanation, because the errors behind them were hidden. Versions 1.0 and later of the `anthropic` SDK no longer accept the `temperature` argument that the action passed, so the call raised a `TypeError`. The error was swallowed, and the action dropped to its plain text search fallback every time.

The model name caused a second failure. The `find` action had been calling `claude-3-5-sonnet-20241022`, a retired model that returns 404, and that error was swallowed in the same way as the `TypeError`. The 9/29/26 change moved the action to `claude-sonnet-5-5`.